A developer building a recipe-suggestion app streams Claude's replies to the screen word by word and wants to log why each reply ended. She reads the reason from the first event that arrives, and every log line comes out empty.

The field she wants is `stop_reason`, which the Claude Messages API uses to say why Claude stopped generating. In a streamed response, its location depends on the event:

- In the initial `message_start` event, `stop_reason` is `null`.
- In the `message_delta` event, the value is provided.
- No other event provides it.

Her logs are blank because `message_start` carries only `null`. The fix is to take `stop_reason` from `message_delta`, the one event that supplies a value. The log can then show `end_turn` for a recipe that finished naturally, or `max_tokens` for one that hit the request's token limit.